**Q: What goes wrong with `audioOption.connect = true` in the Zoom Video SDK?**

Early audio callbacks can be missed. According to the Zoom plugin's UI Integration Guide for the Zoom Video SDK on Windows, setting `sessionContext.audioOption.connect = true` during session join may cause audio to connect before the session is fully established, and an app in that state can potentially miss the early audio callbacks. The guide words this as a possibility rather than something that happens on every join. Its review rated the issue medium severity in the Win32 sample and the C++/CLI Wrapper, and it recommends setting the option to `false` and calling `startAudio()` in the `onSessionJoin` callback.